A startup founder who doubles as product owner fills every available hour of her engineers' schedule when she plans, and the team misses its commitments cycle after cycle. She asks how full a plan should be.

The tips in the `/sprint-planning` skill, part of Anthropic's product-management plugin (repository anthropics/knowledge-work-plugins), advise leaving buffer: "Plan to 70-80% capacity. You will get interrupts." The reasoning is that interruptions will arrive, and a sprint loaded to the limit leaves no room for them. The skill's plan template makes the figure easy to check, since it states planned capacity in points and sprint load in points as a percentage of capacity. Following the tip, she trims the backlog until that percentage lands between 70 and 80.